Working as root, Aiko saved a credential under `/etc/claude`, then launched the process under a service account. It quit with this message:

```
error: Failed to read environment secret file <path> (EACCES: permission denied, open '<path>')
```

Aiko is starting the runner of a Claude Code self-hosted environment (public beta on Team and Enterprise plans), the process that executes cloud sessions on her team's host. The secret file is readable only by the user who created it, so a runner under another user exits.

The fix is to create both the directory and the file as the runner's user, in a directory that user can write to in place of `/etc/claude`:

```bash
mkdir -p <dir>
(umask 077 && cat > <dir>/environment-secret)
```

She then passes that same file path to the `--environment-secret-file` flag of `claude self-hosted-runner`. The location isn't special: any path that the runner process can read works.